Samira, a platform engineer, already collects events from her company's Claude cloud sessions in a monitoring dashboard. Now that ordinary conversations can start remote work on their own, she wonders whether that activity will be missing from her charts or arrive in a form she has to handle separately.

Her existing setup covers it. In the unified Claude experience on Team plans (Chat and Cowork unified), a chat moves into a Cowork cloud session when a task needs to run code or work with files. If the organization has set up OpenTelemetry export, that chat's cloud session sends the same events as other cloud sessions.

The OpenTelemetry setting is in Organization settings > Data and privacy. The behavior depends on the export being set up there, which Samira's team has already done.